Watching a run of a multi-stage study-drafting workflow, a developer notices in its instructions that files for later stages are not to be opened early and that stages may not overlap. He wonders whether this is deliberate.

It is. The clinical-trial-protocol-skill in the GitHub repository anthropics/life-sciences uses lazy loading. It tells Claude to read a step's subskill file, the instructions for that step, only when the step is about to execute, and never in advance or "to prepare". For example, `references/01-research-protocols.md` is read only when Step 1 needs to run. The skill's reason is that pre-reading all subskills wastes context and memory. It also tells Claude to run steps sequentially and not in parallel, with the protocol development Steps 2, 3 and 4 executed in that order.